**Does `limit` cap the results in Admin API lists?**

*I passed `limit=20` in Python and my loop printed far more than 20 Claude Enterprise members. Bug? And does `--limit` in the `ant` CLI act the same?*

```python
client = anthropic.Anthropic()

users = client.organization.users.list(limit=20)

for user in users:
    print(f"{user.id}: {user.email} ({user.role})")
```

That is intended behavior. As you iterate over the results, the SDK fetches further pages on its own, so `limit` is the page size and not a total. To stop after 20 members, break out of the loop yourself.

The `ant` CLI depends on the list. For member and invite lists, `--limit` sets the total number of results. For group and role lists, it sets the page size.